**Which TestDino skill fits these four requests**

A developer might want to see the failed runs on a branch, or to inspect flaky tests. Another might ask for a summary of one test run, or want a failing testcase debugged with its history. All four requests concern automated test results in TestDino, and all four are named as good requests by one skill. That skill is `testdino-runs`, from the TestDino plugin in anthropics/claude-plugins-community.